# Worked Example: Loosening a Rigid Plan

This hypothetical case follows a postdoc through part of the Skill 9 Meta-Framework, the full workflow of the scientific-problem-selection skill in Anthropic's Bio-Research plugin.

She finishes Parameter Strategy (Skill 4) with its four deliverables in hand. She has a complete inventory of the project's parameters, a rationale for why each is fixed or floating, a flexibility matrix for contingencies, and a project ensemble, meaning a family of related projects. The checkpoint asks whether she has fixed 1-2 meaningful parameters while keeping flexibility. She has fixed two, so she continues.

Decision Tree Planning (Skill 5) follows. Its deliverables are a visual decision tree, decision criteria at every branch, a schedule for Level 2 evaluations and a protocol for course correction. At the checkpoint she must say whether she has planned for regular strategic evaluation and not just execution. Her schedule of evaluations lets her answer yes.

Later she concludes that one of her two fixed parameters makes the plan too rigid, the case in which the Skill 4 checkpoint says to adjust. One meaningful parameter will remain fixed, so she treats the change as a minor refinement and follows its three steps:

1. She updates the specific document, here the parameter strategy, and marks the parameter as floating.
2. She checks downstream effects by asking whether the change alters anything else. In her case the criteria at one branch of the decision tree need rewriting.
3. She updates the integration document so that the whole plan stays coherent.